The finance chief of a growing manufacturer has no wish to sell. He wants to acquire a competitor and borrow money to fund it, and he wonders whether an AI-driven bank he read about does that kind of work.

The bank is OffDeal, and Anthropic's OffDeal case study describes its focus at the time as sell-side M&A, meaning that it helped founder-led businesses sell their companies. According to the case study, OffDeal planned to expand beyond that focus by adding three services: buy-side advisory, capital raises and debt origination. The stated aim was to work toward becoming a full-service investment bank. These three services appear in the case study as plans, so they should not be read as offerings that OffDeal already provided when the case study was written.